More than 16 days is the age threshold for pruning a deduplication list of Security posture activity IDs read from Anthropic's Compliance API Activity Feed. The count runs from the time the `id` was stored up to a reference point, and that point is not the current time. An `id` stored 10 days before the reference point stays. The reference point is the latest recorded start of a completed daily 15-day re-read, so each daily re-read that completes needs its start time recorded.